Mei, a bioinformatics researcher, keeps a note on her monitor reminding her to log in to Google Cloud again whenever Claude Code stops working because her credentials have lapsed.

The `gcpAuthRefresh` setting automates this for Claude Code on Google Cloud's Agent Platform (formerly Vertex AI). When Claude Code detects GCP credentials that are expired or cannot be loaded, it runs the configured command to get new ones and then retries the request. Mei adds it to a settings file such as `~/.claude/settings.json`:

```json
{
  "gcpAuthRefresh": "gcloud auth application-default login",
  "env": {
    "ANTHROPIC_VERTEX_PROJECT_ID": "your-project-id"
  }
}
```

Location matters. Placed in project settings such as `.claude/settings.json`, the command runs under the same workspace trust rule that governs hooks in settings files, and that rule includes `-p` sessions in folders she has never trusted.